How much control you keep over Claude during a coding session in the Claude desktop app is adjustable. You might want to approve every edit and command, let file edits through for speed, see a proposed approach before work begins, or leave risk screening to a classifier. Those four preferences correspond to Manual, Accept edits, Plan, and Auto. The setting in Claude Code Desktop that selects among them, and so decides what Claude may do without your approval, is the permission mode.